# Troubleshooting: Claude API spans are missing or detached in a Ruby app

This entry covers OpenTelemetry tracing of Claude API calls from Ruby. A span is the record of one operation, and the tracer provider is the OpenTelemetry object that creates spans.

**Symptom: early Anthropic Ruby SDK calls are not traced.**
Check the startup order. Both `require "anthropic"` and `require "opentelemetry/sdk"` should be present, and a tracer provider must be registered ahead of the first call you expect to trace. Move the registration earlier if a call runs before it. To see what is being produced, print spans to the console:

```ruby
OpenTelemetry::SDK.configure do |config|
  config.add_span_processor(
    OpenTelemetry::SDK::Trace::Export::SimpleSpanProcessor.new(
      OpenTelemetry::SDK::Trace::Export::ConsoleSpanExporter.new
    )
  )
end

client = Anthropic::Client.new
```

**Symptom: one client is not traced.**
Look at how it was constructed. `Anthropic::Client.new(open_telemetry: false)` turns tracing off for that client.

**Symptom: spans exist but do not sit under your own operation.**
Confirm that the SDK call runs while one of your spans is open. The expected shape has three layers: your span holds the SDK span, and the SDK span holds the API span. A call made outside your span does not meet the condition for that nesting.

**Symptom: raw HTTP requests do not connect to your trace.**
When a request bypasses the Anthropic SDK, through plain HTTP or a different client, add the active span's trace context to the request headers before sending:

```ruby
OpenTelemetry::Trace::Propagation::TraceContext.text_map_propagator.inject(headers)
```